Clearing tiny differences manually can be avoided by adding a threshold to the prompt, for example "treat anything under $25 as rounding." A workbook that follows the team's tabs, column names and tie-out cells comes from dropping the prior month's reconciliation into the working folder. Both practices improve the intercompany reconciliation draft returned by Claude Cowork.